Persistence is a notable property of the default design style in Claude Opus 4.8, the warm cream, serif, and terracotta look it uses for web UIs and slide decks. Generic instructions such as "don't use cream" or "make it clean and minimal" tend to swap in another fixed palette without producing variety. Two approaches work reliably:

1. Specify a concrete alternative.
2. Have the model propose options before building.